**Upgrading a Java MCP server so Claude Code can connect**

If a Java-based Model Context Protocol (MCP) server turns Claude Code away because it can't parse the `form` and `url` elicitation modes in the handshake, you can fix the problem on the server side with an upgrade. The affected range is Java MCP SDK 0.11.0 through 0.17.0. With Spring AI, the target releases are 1.0.7+ or 1.1.6+. For the SDK itself, the target is Java MCP SDK 0.17.1 or later.